**Q: Do tools on a remote MCP server get priority over my other tools, or need some special trigger phrase?**

Neither. Once a remote MCP server is connected through the Anthropic MCP connector API, its tools follow the same triggering behavior as any other tool on the Claude API. Triggering means the way Claude comes to call a tool, and remote MCP tools have no separate rules for it.

Suppose your application already has a tool of its own and you then connect a third-party server that provides more tools over the MCP protocol. The new tools are triggered the same way as the existing one. What differs is the setup: the server's documentation, its authentication credentials, its connection instructions, and a check that you trust it.